"Could not read Claude Code config" is the error `claude import` prints when Claude Code can't parse `~/.claude.json`, its file for account details and per-project state. The quick fix is to start Claude Code without arguments, which detects the invalid file and offers to reset it, and then import again:

```bash
claude
claude import
```

If you've edited `~/.claude.json` by hand and want to keep those edits, skip the reset. Correct the JSON syntax in an editor, then rerun `claude import`.